**Worked example: four mornings on the risk detection page**

Priya administers a self-hosted Claude Managed Agents server and opens the risk detection page, which reports on checks of agent sessions, each morning.

*Monday: **Last checked 6 of 9 sessions**.* The page tells her how many sessions went unreviewed but not which. She searches the server log for `call failed`, `no usable reply`, `session not reviewed`, and `session left out`, because those lines name the sessions. She keeps two ordinary explanations in mind: a session can be too large, or the check can reach a limit.

*Tuesday: "Last check didn't finish".* A colleague shut the server down overnight while a check was running, which is enough to fail it. Priya applies the first remedy for this message and for "Failed": she clicks **Run check**. Waiting for the next check would also have been valid.

*Wednesday: "Risk detection limit reached".* The page also shows **Couldn't check any sessions**. The daily spend limit doesn't reset until 12:00 AM UTC, so she waits. After the reset she can click **Run check** or let the daily check run. As an administrator, she selects fewer agents so that checks stay under the limit.

*Thursday: a partial count again.* Priya compares it with Monday's. One shortfall could come from oversized sessions or a limit. A gap that widens from check to check means something else: the server might have lost access to the model. She repeats Monday's log search to see which sessions were missed and which of the four strings appears beside them.